A hotel's front office manager notices that new receptionists hesitate to bring her small questions, such as where things are kept or how the team usually handles breaks. She wonders whether someone else should field them.

The `/onboarding` skill in Anthropic's HR plugin (anthropics/knowledge-work-plugins) recommends assigning each new hire an onboarding buddy. Its stated reason is that "Having a go-to person who isn't their manager makes a huge difference."

The skill's plan template builds the buddy in at three points. The pre-start checklist includes `Assign onboarding buddy: [Suggested person]`, so the choice is made before the start date. On Day 1, the 10:00 IT setup and tool walkthrough is with IT or the buddy. The Key Contacts table lists the buddy for questions, culture and navigation. The manager picks a colleague other than herself for the role.